Filler sections, redundant summaries and boilerplate are the padding to rule out when Claude Opus 5 authors documents for a product. The reports, summaries and Markdown files this model saves to disk often exceed the length that earlier models produced. How much it says in conversation is a different matter, so files call for their own instruction. Tell Claude Opus 5 to cover the substance and to size each document to what the task needs. An instruction of this kind is called explicit length calibration for written deliverables.